`GET /api/ui-state/:stateId`, `PUT /api/ui-state/:stateId` and `GET /api/ui-states` are the three HTTP endpoints for UI state in the UI State and Components Specification, a design spec for the email agent demo in anthropics/claude-agent-sdk-demos. UI state is structured data stored in the database under a state ID such as `financial_dashboard`. The first endpoint gets one state by ID, the second sets or updates it, and the third lists all UI states. Only the listing path uses the plural `ui-states`.

```
GET  /api/ui-state/:stateId - Get UI state by ID
PUT  /api/ui-state/:stateId - Set/update UI state
GET  /api/ui-states - List all UI states
```